Recruiting a targeted audience is part of designing and launching research on Remesh, a platform for conversations with real participants. Two tools with "audience" in their names are listed for use from Claude: one is `apply_recruit_audience` and the other is `estimate_audience_count`. They belong to the Remesh connector, which links a user's Remesh workspace to Claude.